**Troubleshooting: Claude Code isn't following an instruction in CLAUDE.md**

*Symptom:* You wrote a project convention in a `CLAUDE.md` file, which is one of Claude Code's memory files, and Claude acts as though the convention weren't there.

*Check 1: Is the file in the session?* Run `/context`. It breaks the current context window down into system prompt, system tools, MCP tools, custom subagents with their sources, memory files, skills and conversation messages. Look for your file under memory files.

*Check 2: If it's missing, where does it live?* Run `/memory` to see memory file locations across user and project scopes. From there you can open each file in your editor, reach saved memories, and use the auto memory toggle. Compare the location of your file with how `CLAUDE.md` files load. One case is normal: a `CLAUDE.md` inside a subdirectory is loaded on demand instead of when the session starts, so `/context` doesn't show it in the breakdown.

*Check 3: If it loaded, how is the instruction written?* Once `/context` confirms the file is present, the wording is the likely problem. Adherence falls in three situations:

| Cause | What to look for |
| :- | :- |
| Vagueness | The instruction can be interpreted in more than one way |
| Conflict | Two files give opposing direction |
| Length | The file has grown so long that individual rules get less attention |

For example, a user-scope file that asks for one build command and a project-scope file that names another give conflicting direction. `/memory` can open both so that you can reconcile them.